Ingrid builds a desktop development tool that embeds Claude Code. She wants the cost figures inside her product to follow a rate table her application provides, without asking every customer to deploy configuration files.

Claude Code's `modelPricing` setting, which replaces list price in reported spend, is normally read only from managed sources, but host applications have their own route. A host that embeds Claude Code and sets `CLAUDE_CODE_PROVIDER_MANAGED_BY_HOST` can supply a table through the Agent SDK's `managedSettings` option. The table is an object with an optional `multiplier` and an optional `overrides` map of per-model rates.

Two conditions apply. Claude Code uses the host's table only in v2.1.246 or later, and only when no managed source sets the key. If a customer's administrator has already deployed `modelPricing`, for example in `managed-settings.json`, Ingrid's table isn't used.